A data analyst's agent works inside her reporting project, but the CSV exports it needs sit in a separate folder. Each morning she copies the files into the project so that the agent can read them.

The Claude Agent SDK lets her skip the copying. A session runs in its working directory, set with `cwd`, and tools can reach files outside it once their paths are added with `add_dirs` in Python or `additionalDirectories` in TypeScript. She keeps `cwd` on the reporting project and adds the exports folder's path to `add_dirs` in her `ClaudeAgentOptions`.

The grant has a limit: additional directories give file access, not configuration. The working directory is what Claude Code reads to decide which project's settings and hooks load, so `cwd` should stay on the project whose configuration she wants.